A backend developer at a small logistics firm has been adding rules to her company's AI agent for months. Each time a new requirement arrives, she faces the same question: should this piece of behavior be a function the agent calls, a packaged set of instructions, or a separate helper agent with its own job? She has no consistent way to choose.

Anthropic's Code with Claude event lists a session on composing multi-agent systems with skills and MCP that addresses this question. Its description opens by asking, "When does logic belong in a tool, a skill, or a subagent?" The session teaches a decision framework for choosing among those three places. Participants learn it by doing, taking apart an existing inventory agent on Claude Managed Agents and running evals after each change.